# Risk register: adopting async tools on the Claude API

Async tools let an application answer a slow custom tool call with a *running result* (`"status": "running"`) and send the output afterward as a *late result*. Claude pauses through the wait tool (`wait_20261101`). The risks below apply on any model that supports the feature.

**R1. A risky action runs early.** While an async call is in progress, Claude can call a deploy or payment tool before the approval or check has passed. *Control:* the application's own code enforces the approval or check.

**R2. The wait tool is dropped or added late.** A request whose `messages` hold a running or late result must include the wait tool entry, even after all calls have ended. Adding it midway alters `tools`, which affects prompt caching and preserved thinking. *Control:* include it on the first request and on each later request that sends `tools`.

**R3. Name collision.** An existing custom tool named `wait` isn't accepted as the wait tool, and `tools` can't contain both. *Control:* rename the custom tool.

**R4. Endless waiting.** One wait is limited to the smaller of `timeout_seconds` (set by Claude) and `max_wait_seconds` (set on the tool). If neither is present, no limit exists. Even with a limit, Claude can call `wait` again, and a wait that exceeds the cache's lifetime loses the cache. *Control:* consider a limit of your own, and end any async call that you've given up on.

**R5. A lost reply.** If a user message is sent while Claude is calling other tools, there is no wait answer to carry Anthropic's recommended instruction about replying to the user, and Claude's reply often doesn't reach the application. *Control:* keep a non-urgent message until Claude calls only `wait` or ends its turn.